A C2PA manifest on a supported media file from the Claude API's code execution tool is cryptographically signed and lives in the metadata of the copy downloaded through the Files API. It names Anthropic as the issuer, includes a timestamp, and states the action as "Claude provided this file at the request of a user and may have created or modified the file contents." It contains no information about the developer, the developer's organization, or the request.